**CVP applications and additional cloud accounts**

A Cyber Verification Program (CVP) application covers one Claude organization, so each organization needs its own. An organization that is already approved doesn't have to apply again to add a cloud account. The admin does two things instead: links the account to the same Anthropic organization in the Verification Portal, and turns on the organization's access tier for the new account.